At a video game studio, Claude pulls crash reports from an outside service while chatting with engineers in Slack. The developer's rotation script stores a new key and cancels the old one at the crash service on the very next line.

Those two steps need a gap. The key is a credential in a Claude Tag Bundle, a holder of secrets for outside services, managed through the Claude Tag API (beta, available to Claude Enterprise organizations only). After a rotation, Claude Tag picks up the new secret within about a minute. That includes work already underway, so a task that began before the update moves to the new key as well. The safe order is to update the credential, wait a few minutes, and then revoke the old secret at the crash service.